The head of platform engineering at a media company has let coding agents pull in open source packages, and his staff now spend hours checking what those agents install. He wants components that people and automated agents can both use without that repeated checking, and he wonders whether Chainguard addresses this.

Chainguard's Claude Marketplace listing says it gives engineers and AI agents "hardened, trusted, and production-ready artifacts," meaning software components prepared for use in production. The listing names three reasons organizations use Chainguard: to prevent AI supply chain attacks, to increase engineering velocity while reducing toil, and to maintain continuous compliance. The second reason matches his complaint about lost hours, and the first matches his worry about what agents bring in. These are Chainguard's own statements about its customers' goals, so he treats them as claims to test in an evaluation.